How soon can you remove a management credential that you are swapping out in a Claude organization? Not when the new key is first created. Wait until the program runs on the new key and you have checked that its requests succeed. If a call fails with `403 Forbidden` because the new key lacks a scope, that condition isn't met yet. Removal is the last of the three steps for replacing an Admin API key, whether it is the Console or the Enterprise kind.